**Enterprise-grade agents for the office of the CFO**

Bringing enterprise-grade agents into the office of the CFO is the stated aim of PwC's partnership with Anthropic. The statement placed agentic AI as the third of three waves that have reshaped professional work, following productivity tools and then cloud and search. It was published in Anthropic's Cowork announcement of February 24, 2026, and came from PwC's Anthropic Alliance Leader, Sanjay Subramanian.